**New key version or brand-new key: does Claude Platform care which?**

I've been treating "rotate" and "replace" as the same job in our planning notes.

**Answer:** Split them into two jobs, because the work differs a lot. A customer-managed key (CMEK) is the key in your AWS KMS, Google Cloud KMS or Azure Key Vault that Anthropic uses to encrypt your data.

- **Rotating** changes the key material within the same key. You don't change anything in the Claude Console.
- **Replacing** means using a different key. On Claude Platform that requires a new workspace with the new key, and you move your traffic to it, since attaching a key is permanent.

Organizations get CMEK through Enterprise Frontier Safeguards, which is in beta, or through Enterprise Data Controls.